Marek set a variable to `1`, expecting a side panel to appear in his chat app, and nothing showed up. He is a front-end contractor adapting the Claude Customer Support Agent quickstart from the anthropics/claude-quickstarts repository.

Whether each sidebar is included is decided in the quickstart's `config.ts` file, which reads two environment variables:

```typescript
const config: Config = {
  includeLeftSidebar: process.env.NEXT_PUBLIC_INCLUDE_LEFT_SIDEBAR === "true",
  includeRightSidebar: process.env.NEXT_PUBLIC_INCLUDE_RIGHT_SIDEBAR === "true",
};
```

Both `includeLeftSidebar` and `includeRightSidebar` are booleans, and each is true only when its variable equals the string "true". Marek's `1` fails that comparison, so the value comes out false. To include the left sidebar he sets `NEXT_PUBLIC_INCLUDE_LEFT_SIDEBAR` to "true", and to include the right sidebar he sets `NEXT_PUBLIC_INCLUDE_RIGHT_SIDEBAR` to "true".